At a car dealership group, a developer notices that the morning's first call from the inventory assistant gets no benefit from the `cache_control` field he added, while the calls that follow shortly after do. He starts drafting a separate upload step to store the shared prompt text.

What he sees is how prompt caching works on the Claude API. For each request with caching enabled, the system first checks whether the prompt prefix, up to the cache breakpoint (the point where the cacheable portion ends), is already cached from a recent query. On a match, the cached version is used, cutting processing time and cost. With no match, the full prompt is processed, and the prefix is cached once the response starts. So the ordinary first request populates the cache itself, and later requests with that prefix read from it while the entry lasts, 5 minutes by default.